A hotel booking platform uses Claude to write one-line replies to guest reviews. Its Messages API calls have always told the model to skip reasoning and answer straight away. The developer now plans to upgrade to Claude Sonnet 5.6 and expects to carry that setting over unchanged.

It won't carry over. Claude Sonnet 5.6 always thinks, meaning thinking can't be turned off on it, and code that turns off thinking fails on a model that always thinks. Turning off thinking is done with `thinking.type` set to `"disabled"` or `"between_tools"`, so that part of the request has to go. For code moving to Claude Sonnet 5.6 from thinking off, the starting point on Claude Platform is `low` effort. Low effort works both on models that always think and on models that allow thinking to be turned off.